`github.com/anthropics/anthropic-sdk-go/v2` is the Anthropic Go SDK for the Claude API. Its latest version is `2.27.0`, and it uses context-based cancellation and functional options. The `anthropic` crate on crates.io is the Anthropic Rust SDK, which is in beta. It is an async client with typed requests and errors, and its latest version is `0.5.0`.